**`extract_xml` and `parse_tasks` on the orchestrator's reply**

`extract_xml(text, tag)` and `parse_tasks(tasks_xml)` are the two Python functions that the Claude Cookbook orchestrator-workers recipe uses to read the orchestrator's reply. The orchestrator is the LLM that plans the subtasks. `extract_xml` pulls the content of a named XML tag with a regex, and it is called once for `analysis` and once for `tasks`. `parse_tasks` then converts the tasks XML into a list of dictionaries.

```python
analysis = extract_xml(orchestrator_response, "analysis")
tasks_xml = extract_xml(orchestrator_response, "tasks")
tasks = parse_tasks(tasks_xml)
```